**Ownership of published skills and plugins**

Published items are the skills and plugins that have been added to a Claude organization's library on a Team or Enterprise plan. They are managed by the organization. As a result, the item's place in the library doesn't depend on the person who wrote it: if the author leaves, the published skill or plugin stays in the library.